Some requests to Claude deserve a thorough answer, and others mainly need to be quick and inexpensive. A single Claude model can cover both cases when the developer adjusts how freely it spends tokens. Spending more buys extra capability, while spending less trades a portion of that capability for speed and lower cost. On Claude Platform, the control for this balance between response thoroughness and token efficiency is called the effort parameter, and it works on models that support effort, such as Claude Opus 5.6 and Claude Sonnet 5.6.